Eight grants worth a total of $100,000 came to the nonprofit Outdoorithm Collective in the first year of a new prospecting approach, mostly from cold outreach. Its co-founders, Justin Steele and his wife Sally, had applied to all of the roughly 75 funders judged worth pursuing. That shortlist came out of 3,000 matches, 90% of which were thrown out as poor fits. The filtering was done by a Python prototype that Steele built using Claude Sonnet to write the code, the approach from which Kindora grew.